`BetaBrowserHoverInput`, the input of the `hover` action in the Claude API's beta browser toolset, has two fields. `target` is a `BetaBrowserClickTarget`, which is either a viewport coordinate or an element reference. `tab_id` is optional, takes a string or null, and names the tab to act on; if it is omitted, the active tab is used. This input moves the cursor to a coordinate on the active tab:

```json
{
  "target": { "type": "coordinate", "x": 120, "y": 300 }
}
```